**My issuer and service account exist. What ties a specific SPIRE workload to that Anthropic service account?**

A federation rule does. It matches two claims of the JWT-SVID, the identity token that SPIRE issues: `sub`, which holds the workload's SPIFFE ID, and `aud`, the audience that you configured the spiffe-helper sidecar to request. A token that matches maps to the service account named in `target` for Claude API calls.

```json
{
  "name": "spire-inference-worker",
  "issuer_id": "fdis_...",
  "match": {
    "subject_prefix": "spiffe://prod.example.com/ns/inference/sa/worker",
    "audience": "https://api.anthropic.com"
  },
  "target": {
    "type": "service_account",
    "service_account_id": "svac_..."
  },
  "workspace_id": "wrkspc_...",
  "oauth_scope": "workspace:developer",
  "token_lifetime_seconds": 600
}
```

Here `subject_prefix` is checked against `sub` and `audience` against `aud`, so `audience` should hold the same value as spiffe-helper's `jwt_audience`.